**Q: I thought timeouts always surfaced as errors, so why does my Claude response have a stop reason called `server_timeout`? Do I have to start over?**

Not necessarily. `server_timeout` is a beta `stop_reason` value in the Claude Messages API, tied to Resumable Messages, the beta feature that lets one turn span several requests. It means the API ended a request that had Resumable Messages enabled, at or before its server timeout.

Treat what you received as truncated. Then inspect `stop_details.resumption` on the response: if it has the type `available`, resume the turn. Make that check before resuming, because the `available` type is the condition for doing so.